At a publishing house, a reconciliation script deletes its stand-in record the first night an attestation disappears from Anthropic's results, then creates a fresh one when it returns. Reviewers see duplicates.

The Claude Compliance API's daily Security posture check defines a steadier lifecycle for a row 10 placeholder, the record kept when the endpoint shows an attestation with no matching stored Activity Feed activity. Resolve it when two runs in a row do not show the attestation. If the attestation shows again, reopen the same placeholder instead of making another.

Resolution is flagged for review unless one of these holds: a newer stored activity for the control explains it, an unresolved row 10 mismatch for the control explains it, or both runs show the `status` `descriptive`. In those cases the script resolves the placeholder without a flag.